The anthropics/claude-agent-sdk-typescript repository runs its GitHub Actions workflow jobs that call Claude with three protections. The first is an egress-firewall runner, which filters a job's outbound network traffic. The second is a network allow list, which names hosts those jobs may reach. The third is auto permission mode for steps that run the Claude Code action. The repository's CLAUDE.md instructs coding agents: "Keep them when you add or edit a workflow."